**Q: We run two Anthropic organizations. Could both share a single S3 bucket for EFS, and can we drop the bucket later if it becomes a hassle?**

Plan on one bucket serving one Anthropic organization only, so don't design around sharing it.

As for dropping it, customer-owned storage (your own bucket) is reversible only in part. You may swap in a different bucket or stop using yours. Stopping has a consequence, though: the workspace comes off Enterprise Frontier Safeguards (EFS) when you do. A second effect can outlast the bucket, because using customer-owned storage can turn on Access Transparency permanently. All of this applies to EFS on Claude Platform on AWS, where it is in beta.